**Q: I keep seeing "MCP" whenever people talk about connecting Claude to things. What do the letters mean, and is it proprietary?**

The letters stand for Model Context Protocol, and it is not proprietary: MCP is an open-source standard. You will usually meet the term in the phrase "MCP server," which is the thing that connects Claude to an API you have access to, so that Claude can use it in chat, in Claude Code, and in apps built with the Claude API. The open-source part has a practical result, which is that other AI assistants and code editors that support MCP can use the same server.